# The Claude Approvals policy file

Claude Approvals learns two things from its policy file, `.claude/approvals.yml`: who has to approve a pull request, and when Claude itself may approve it. The file is a list of rules. Every rule names a set of files under its `paths` key and states what a pull request touching those files needs, such as the number of people who must approve.

The starter policy is a compact example:

```yaml
# .claude/approvals.yml
version: 1
mode: observe
rules:
  - purpose: "A change takes two people. When Claude's review passes, one is enough and Claude approves."
    paths: ["**"]
    verdict: { claude: comments, seats: 2 }
    override:
      - { if: "claude/code_review = pass", verdict: { claude: approves, seats: 1 } }
  - purpose: "A change in a .claude folder takes two people."
    paths: ["**/.claude/**"]
    nested: inherit
    verdict: { claude: comments, seats: 2 }
```

Once it is enforced, this policy asks for two people on a change, or one person when Claude's review passes.

In the first rule, the pattern `"**"` matches every file in the repository. The `verdict` states what Claude does and who has to approve: `{ claude: comments, seats: 2 }` requires two people, one of whom can be the pull request's author, and has Claude comment.

As written, the starter policy is not yet enforced. Because of the line `mode: observe`, the **Claude Approvals** check on a pull request only shows what the rules would decide. The rules become enforced when that line is deleted from the file.